A bootcamp instructor named Tomás is preparing a lesson on threads. One student's scraper drops items now and then without raising an error, and he wants a worked example of an AI reviewer explaining how data can vanish that way.

He can use the Python web scraper review in the Claude Cookbook memory tool tutorial, published May 22, 2025 and run with Claude Sonnet 4.6 (`claude-sonnet-4-6`). The memory tool lets Claude save what it learns in files under `/memories`, and this review is the lesson it saves. The code under review appends to shared lists:

```python
self.results.append(result)
self.failed_urls.append(result["url"])
```

Claude's explanation is that Python's `list.append()` is not atomic in all scenarios, meaning it is not always completed as one uninterrupted step. According to the review, when multiple threads call `append()` simultaneously, the internal list operations can interleave, and one thread's append overwrites another's. The review calls this a lost update.